Ingrid looks after a long-running billing application that she knows line by line. A colleague suggests letting an AI agent work in it, and her first question is whether the tool might start rewriting files she never agreed to touch.

Anthropic's article on the key benefits of transitioning to agentic coding answers this for Claude Code, which runs in a terminal or IDE with full access to read and modify a codebase. The article states: "You maintain full control: Claude Code asks for your approval before making any file changes." So, as Anthropic describes it there, the tool's ability to modify code is paired with an approval step. Ingrid would be asked before a file is changed, and the decision to allow the edit stays with her.